Neither `BetaManagedAgentsSessionErrorEvent` nor a `BetaManagedAgentsSessionStatusIdleEvent` with `StopReason.Type` equal to `"requires_action"` ends a Go stream loop for Claude Managed Agents. The error event reports a problem while work can stay open. The idle event with that stop reason says the session is waiting on the client. Code written with the Anthropic Go SDK's beta namespace keeps calling `stream.Next()` after either of them.

```go
events:
for stream.Next() {
    switch event := stream.Current().AsAny().(type) {
    case anthropic.BetaManagedAgentsSessionErrorEvent:
        fmt.Printf("\n[Error: %s]\n", event.Error.Message) // no break
    case anthropic.BetaManagedAgentsSessionStatusIdleEvent:
        if event.StopReason.Type != "requires_action" {
            break events
        }
    }
}
```